Imagine that the fingerprint comparison on a Claude Enterprise MCP tunnel turns up a certificate authority (CA) nobody can account for. One possibility to eliminate is an older CA that some install continues to serve, and "Revoke an unused certificate", followed with an Owner, tests for that at its start. Should the CA remain a mystery afterward, revocation by the Owner isn't the end of the matter: you also respond to a compromised MCP tunnel.